**Can a string and an object share one roster?**

Yes. A developer who starts a Claude Managed Agents (beta) coordinator with self-delegation alone, and later creates a cheaper worker, adds the worker's ID string beside the existing `{"type": "self"}` object. Mixing the two is valid in the `predefined_agents` list under `subagents` of a `multiagent_20261001` block. The Python lines below show the roster before and after, with `worker` being an agent returned by `client.beta.agents.create`. Self copies match the coordinator's model, system prompt and tools, minus the ability to delegate further.

```python
# Before: the agent itself is the only entry
before = {"type": "enabled", "predefined_agents": [{"type": "self"}]}

# After: an ID string and the self object together
after = {"type": "enabled", "predefined_agents": [worker.id, {"type": "self"}]}
```